**Q: I'm an Owner, yet the Claude in Academy toggle won't move. It says "Your organization's policy doesn't allow changing this setting." Are my permissions broken?**

That message is what appears when an organization has a HIPAA-ready configuration. Claude in Academy, the setting that lets users use Claude while learning in Claude Academy, isn't available to HIPAA-ready organizations, so the toggle is locked and displays "Your organization's policy doesn't allow changing this setting." Owners and Primary Owners can normally change the setting at any time, but the lock comes from the configuration rather than from your role.

Your users aren't shut out of Claude Academy because of it. They can still sign in and view courses.